When a Claude Code plugin skill is revised after testing, the usual changes fall into five kinds. Edge case handling gets added, ambiguous instructions are clarified, missing examples or scripts are supplied, long parts of SKILL.md are relocated to the references/ directory, and the description's trigger phrases (the exact things users would say to invoke the skill) are made stronger. That list of common improvements comes from the skill-development skill in Anthropic's plugin-dev plugin.